**Q: Last time we hired, the poor guy sat around for hours with no gear and no idea who to follow. I heard the onboarding checklist in Anthropic's Small Business plugin plans for both of those. True?**

Yes, the hiring-screener skill's onboarding checklist handles them in two groups. The equipment group covers tools, a laptop or tablet, uniforms, PPE (personal protective equipment) and a vehicle, all ordered with enough lead time that day one is not spent waiting.

The people and schedule group names who the new hire reports to and who they shadow in week one. It also includes the day-one schedule laid out hour by hour and introductions to everyone they will work with.